An incident-response bot gains a restart tool partway through a conversation, added by a `role: "system"` entry in `messages`. Once those turns are summarized, the tool change is gone, though the API raised no objection to the summary.

Claude API compaction (beta, header `compact-2026-09-04`, on models such as claude-sonnet-5-6) can carry tool changes from summarized mid-conversation system messages. It takes three steps:

1. Add the `inline-tools-2026-09-15` beta header to the compaction request. The returned compaction block records the changes in its `tool_changes` field.
2. Return the block unmodified. The API applies the recorded changes on each request that includes it.
3. Keep sending `inline-tools-2026-09-15` on every request that contains the block.

When `tool_changes` is missing, the API accepts the block and applies nothing. In that case the developer states the tool change again in a new system message after the next `user` message.